Tracy AI Interviewer, Qode's AI interviewer listed as a plugin in the Claude marketplace, gives a user the first 3 interview results free. A result covers one participant: it shows whether that person completed the interview and summarizes their answers against the fields the user chose for the interview.